The WordPress plugin for Claude is not limited to building new sites. Its Claude marketplace listing says it can also work on a site the user already has, and it names five tasks for such a site: refining pages, updating menus, connecting a domain, checking traffic and updating the design. These tasks are handled in conversation with Claude.